A coding bootcamp instructor is revising her debugging lessons. Students ask how the daily work of repairing bugs might change, and she wants a stated direction from a real company rather than a guess.

Anthropic's case study on Sentry, the software monitoring platform, offers one. Sentry is building toward a workflow in which the most actionable bugs are detected, diagnosed and fixed automatically, with developers reviewing proposed changes rather than writing them. This is a direction Sentry is working toward, and it concerns the most actionable bugs.

Claude Managed Agents handles the agent infrastructure in this plan. That lets the team focus on expanding what Seer, Sentry's AI debugging agent, covers and on pushing the boundary of what automated debugging can handle, without the operational overhead of maintaining a custom runtime.